**Which Google Cloud services does the Claude Gateway reference deployment in anthropics/claude-code use?**

The Google Cloud example in `examples/gateway/gcp` of the anthropics/claude-code repository is built from these pieces:

- Cloud Run or GKE, as two alternatives for running the gateway
- Cloud SQL for PostgreSQL
- Secret Manager
- Service-account auth to Agent Platform, which was formerly named Vertex AI

Agent Platform is the upstream for Claude Gateway in this deployment, and the gateway authenticates to it with a service account. Anthropic supplies these artifacts as a working example that you adapt to your own environment, not as a supported production deployment.